**Questions and answers on `.claude/commands/review-pr.md` in anthropics/claude-code-action**

*What does the file ask Claude to do?*
It defines a command whose description is "Review a pull request". Claude is directed to carry out a comprehensive code review of the pull request and to do it through subagents, reviewers that are each given a key area to examine.

*Does everything a subagent reports get posted?*
No. Feedback has to pass two judgments. Claude tells each subagent at the outset to provide only noteworthy feedback. When the subagents are done, Claude goes over their findings and posts only those that it also considers noteworthy. A finding that a subagent thought worth reporting stays off the pull request if Claude does not agree.

*Where does posted feedback appear?*
That depends on its kind, and the command closes with three lines on the subject:

```
Provide feedback using inline comments for specific issues.
Use top-level comments for general observations or praise.
Keep feedback concise.
```

A specific issue goes in an inline comment, placed on the lines it concerns. A general observation goes in a top-level comment, and praise does too. Brevity is required in either place.

*Which tools does the command list?*
Its frontmatter, the settings block at the top of the file, has one line for tools:

```
allowed-tools: Bash(gh pr comment:*),Bash(gh pr diff:*),Bash(gh pr view:*)
```

All three entries are pull request commands of `gh`, the GitHub CLI. They share the prefix `gh pr` and differ in the subcommand that follows it: `comment`, `diff` or `view`.